**Why members cannot use a plugin's skills, and who can ship the fix**

A version stored through the Claude Platform Plugins API is not necessarily usable. The server must also register the version's skills with claude.ai, and no API field shows whether that finished. The error `registration_pending` announces an incomplete registration, but uploads that failed in other ways can leave one too.

Diagnosis begins by ruling out the version's content scan and the plugin's installation settings. A scan might, for instance, be `errored` with reason `scan_invalid_archive` (written with hyphens under the `ce-plugins-2026-09-01` beta). Very repetitive content can cause it, as can two paths that differ only in case, Unicode normalization, or trailing dots and spaces, like `Read.md` beside `read.md` in a Git-synchronized plugin. The remedy is changed files, such as one renamed file, in a new version.

Who can store that version varies. The API accepts uploads for an organization-owned plugin in a `manual` marketplace, with the risk that members lose an unpinned plugin. A member-owned plugin in a `manual` marketplace is closed to API uploads, and its owner adds versions in claude.ai. In a marketplace synchronized from Git, the change goes into the repository and becomes a version at the next synchronization. Someone who manages the marketplace can start that synchronization in claude.ai, whereas the API has no means to.

Once scan and settings are cleared, the pin determines the registration fix. A plugin is pinned when `served_version_id` has been set to choose the version members receive. For an unpinned plugin, uploading the same files again reruns registration. A pinned plugin needs two steps: upload the files as a new version, then set `served_version_id` to it. While pinned, an upload alone registers nothing, and neither does setting the version that is already served.